The plugin-validator agent runs first in Phase 6 (Validation & Quality Check) of `/plugin-dev:create-plugin`, the plugin-dev command that guides creation of a Claude Code plugin. Its checks cover five areas: manifest, structure, naming, components and security. After reviewing the validation report, Claude is told to address any critical errors. Warnings are handled more selectively, since the instruction is to fix those that indicate real problems.